**Command walkthrough: patching the SMTP password into the Kubernetes Secret**

A self-hosted Claude Managed Agents server signs in to its SMTP server with the password in the environment variable `CMA_MAIL__PASSWORD`. On Kubernetes that variable comes from the `cma-server-keys` Secret. Skip the password entirely, and remove `username` from the `mail` settings, when the SMTP server needs no sign-in.

Run the first command by itself, type the password and press Enter. Entering it this way keeps it out of your shell history.

```bash
IFS= read -rs SMTP_PASSWORD
```

The second command writes the value and then clears the shell variable:

```bash
[ -n "$SMTP_PASSWORD" ] && printf '{"data":{"CMA_MAIL__PASSWORD":"%s"}}' "$(printf %s "$SMTP_PASSWORD" | base64 | tr -d '\n')" \
 | kubectl -n cma-server patch secret cma-server-keys --type merge --patch-file /dev/stdin
unset SMTP_PASSWORD
```

The `-n` test skips the patch when the variable is empty. The inner `printf` and `base64` encode the password, and the outer `printf` places it in a `data` object. The patch leaves the Secret's other keys in place, and the output `patched` means that it worked.

Check the names against your values file. When `server.secretName` is set, that name replaces `cma-server-keys`. When the file has `earlierNames: true`, the earlier object and command names apply.

After you restart the server, which fails any risk detection check in progress, make two checks. Send a test email to each recipient, and read whether the SMTP server accepted it:

```bash
kubectl -n cma-server exec deployment/cma-server -- /usr/local/bin/cma-server check-mail \
  -config /etc/cma-server/config.yaml -to user@example.com
```

Then find `risk detection digest email: on` in the startup log to confirm that the servers use the settings.